Citation-based verification asks Claude to attach quotes and sources to every claim it makes. The result is a response that can be audited, because each statement points to the material behind it. It is counted among the basic strategies for minimizing hallucinations, the term for generated text that is factually incorrect or at odds with the given context. Cited answers can still contain errors, so critical information should be validated.